**Workflow integration audit: which customers, and what do I record?**

The Scale stage chapter of Anthropic's Founder's Playbook suggests covering your top ten customers and asking Claude to help you build the audit. For each customer, you document four items:

- the automations they've built
- the integrations they depend on
- the team workflows that run through your product
- your estimate of their switching cost

The exercise belongs to the guide's discussion of workflow lock-in, its term for a product becoming harder to leave as customers embed it in their daily operations. Switching cost is recorded as your own estimate for each account.